**Q: I manage a small company and I'm piecing together Claude's plan history. Who was the Team plan meant for when Anthropic was first promoting it?**

Businesses. Anthropic's notice about the Consumer Terms of Service update effective May 1, 2024 called the Claude Team plan new and presented it to businesses looking to boost their productivity, saying the plan helped them collaborate with Claude. The Team plan mention appeared alongside the announcement that Claude was available as an iOS app through the Apple App Store. The terms update itself was about something else: paying for and managing subscriptions to consumer services, such as Claude Pro, that were purchased via an app.